`ZoomVideoSDKResolution_360P` is the resolution that the Zoom Video SDK raw capture guide, in the Zoom plugin of anthropics/knowledge-work-plugins, suggests for a raw data subscription feeding AI processing. For display, the guide subscribes separately at the higher `ZoomVideoSDKResolution_720P` through the Canvas API. The pairing is given as a performance tip.

```cpp
// Subscribe at lower resolution for AI processing
pipe->subscribe(ZoomVideoSDKResolution_360P, aiDelegate);

// Subscribe at higher resolution for display (Canvas API)
user->GetVideoCanvas()->subscribeWithView(hwnd, aspect, ZoomVideoSDKResolution_720P);
```